# Worked example: reviewing a widened replacement condition

Suppose a pull request to `anthropics/terraform-provider-anthropic` widens a `RequiresReplaceIf` condition, so that a change which used to update a resource in place now replaces it. The repository's REVIEW.md counts forced replacement as a break in the class where the same configuration plans differently.

**Choosing the symptom.** A finding describes what an existing user would see, in Terraform's own terms. The options REVIEW.md gives are the validate or plan error, the state decode error, `# forces replacement`, a plan that is never clean, and a silent change at apply. Here the reviewer writes that the plan shows `# forces replacement`.

**Offering a way out.** When a compatible alternative exists, the finding states it. REVIEW.md's list runs: deprecate first, accept both spellings for a release, add a state upgrader, narrow the condition, keep the old default. Narrowing the condition fits this pull request.

**Handling a CI miss.** Assume CI's `breaking-changes` job, built on `tools/tfcompat`, stayed green. REVIEW.md lists `RequiresReplaceIf` conditions that depend on particular values among the job's blind spots. The reviewer therefore asks for the check to be added to `tools/tfcompat`, and for a row in the tool's mutation table at `tfcompattest/toy_test.go` proving that the class is now caught. The author can deliver that in this pull request or in a follow-up.

REVIEW.md explains why it asks for a new check, or for a provider test when the break happens while talking to the API: "A break that review finds and the tooling never learns is one a user finds next time."